**How do I get a document from Drive into a Claude chat? Can I add several?**

Click the plus sign in the Claude chat interface and select "Add from Google Drive." From there, either search your recently accessed documents or paste the document's URL. When you send your message, Claude accesses and processes the document and uses it in its response.

Several files in one chat is fine, and it gives Claude fuller context. The limit is that the files must fit within the conversation's context window, the amount of content Claude can work with in that chat.